**Q: My setup script adds domain entries to a Claude Tag Bundle, and on the second run it stops with a 409 `domain_already_exists`. Do I have to delete the old entry and recreate it?**

No deletion is needed. When a request to add a domain entry fails this way in the Claude Tag API (in beta, Claude Enterprise organizations only), the Bundle already has an entry with the same `match` and `action`. That entry has the same effect as the one you tried to add, so use it.

Your script can read the existing entry's ID from `error.details.domain_id` and continue with that ID. This advice covers add requests. If an update fails with the same code, the entry you tried to update keeps its earlier behavior.